The owner of a mid-sized furniture chain in Colombia notices that most of her buyers write to the shop on their phones. She wants those chats to end in booked showroom visits and paid orders without hiring a larger sales team, and without replacing the customer database and payment system she already runs.

Vambe builds a product for businesses like hers. It is a small Chilean software startup that makes conversational AI for mid-sized businesses across Latin America. Its platform automates sales conversations, qualifies leads (sorting likely buyers from the rest), schedules appointments and completes transactions directly within WhatsApp and Instagram. It connects to a company's existing CRM (customer relationship management system), booking tools and payment processors, so the work happens inside the messaging apps while drawing on systems the business already has.